A Claude artifact, meaning a doc, deck, design or similar work that Claude keeps open beside the conversation, can serve as the starting point for the next one. The user doesn't have to explain the work again. With a Claude Doc already made, a short request such as "Turn this Claude Doc into a six-slide deck" is enough for Claude to build the presentation from it.